`clips:read:master` is a classic Zoom OAuth scope, a named app permission, filed under Zoom Clips. The partner-built Zoom plugin for Claude in `anthropics/knowledge-work-plugins` reproduces Zoom's description of it, "view your subAccount clips info", in its classic scopes reference. The scope has exactly one associated API, which is List all clips.